The `/legal-clinic:build-guide` skill in Anthropic's legal-clinic plugin compares the chosen practice area with the ones listed under `## Clinic profile` in the clinic's CLAUDE.md. If the area is missing, the skill still writes the guide but warns the supervisor that student-facing skills won't route intakes to that area until the profile lists it. The area can be added later with:

```
/legal-clinic:cold-start-interview --redo
```